**CSRF in OAuth and the `state` parameter**

The Zoom plugin is a partner-built Claude plugin, kept in the GitHub repository anthropics/knowledge-work-plugins, for planning, building and debugging Zoom integrations. Among its OAuth materials is a concept page, `skills/oauth/concepts/state-parameter.md`, whose lesson is that the OAuth `state` parameter prevents Cross-Site Request Forgery (CSRF) attacks in OAuth flows.

The plugin explains the threat by describing a flow that has no `state`. An attacker starts an OAuth flow and receives an authorization code in the callback. The attacker then tricks the victim into visiting the callback URL with that code attached. The victim's app exchanges the code, which links the attacker's Zoom account to the victim's app account, and the attacker ends up with access to the victim's app data.

The defense, as the plugin lays it out, has five steps. First, the app generates a random state value before it redirects the user to OAuth. Second, it stores that value in the user's session. Third, Zoom includes the state in the callback. Fourth, the app verifies that the returned state matches the one held in the session. Fifth, if the two do not match, the app treats the request as CSRF and rejects it.

Randomness in the first step matters. The Zoom plugin lists a predictable state as a common mistake, giving `Date.now().toString()` as a value that an attacker can predict. It calls instead for a cryptographically random value, such as `crypto.randomBytes(16).toString('hex')`.